**The familiarity sentence in the Claude Fable 5.1 search-verification prompt**

Anthropic's search-verification prompt, system prompt text for Claude Fable 5.1 when it answers from memory at `low` effort, ends with a sentence about familiarity. After asking the model to search a name before answering, the prompt extends the rule to names that the model partly knows, and explains why:

```text
This holds even when you have some background on it — partial background is exactly what makes an out-of-date answer sound authoritative, so familiarity is not a reason to skip the search.
```